A knitting-pattern startup generates stripe sequences with small scripts. Today its developer asks for code, copies it into a file, runs it by hand and opens the result to check it. Could a single request cover all of that?

Claude Managed Agents (beta) can carry out such a task in several steps from one user message. The quickstart shows it with a coding agent on `claude-opus-5-6` that has the prebuilt `agent_toolset_20260401` tools. The message is: "Create a Python script that generates the first 20 Fibonacci numbers and saves them to fibonacci.txt". The streamed output looks similar to this:

```text
I'll create a Python script that generates the first 20 Fibonacci numbers and saves them to a file.
[Using tool: write]
[Using tool: bash]
The script ran successfully. Let me verify the output file.
[Using tool: bash]
fibonacci.txt contains the first 20 Fibonacci numbers (0 through 4181).

Agent finished.
```

The `write` call creates the script. The first `bash` call runs it in the sandbox, and the second checks the file.